Enterprises "waste countless hours in meetings about meetings, buried under layers of brand bureaucracy," according to Michael Carter, who predicted that AI tools will remove that overhead so teams can concentrate on building stronger brands. The accompanying goal is a dynamic system that lets brands grow and adapt without losing their core identity, making traditional brand books obsolete. Both the prediction and the goal come from the co-founders of brand.ai, Carter and Chelsey Susin Kantor, in Anthropic's case study on their Claude-powered platform.